**Security briefing: unified Claude chat and Cowork on Claude Enterprise**

*Scope.* This briefing covers the unified Claude experience, in which Claude chat and Claude Cowork form one product for Claude Enterprise plans.

*Existing controls.* An organization that has already approved Claude chat will find that the unified experience builds on the enterprise controls it uses, single sign-on (SSO) and the Compliance API among them. Anthropic states that data is still encrypted in transit and at rest, and that it does not use the data for model training by default.

*Where agentic work runs.* Claude performs agentic work in cloud sessions. Three properties describe them:

1. Each session has its own isolated virtual machine.
2. Network egress, meaning outbound network traffic, is off by default for Claude Enterprise.
3. Connector credentials are kept outside the sandbox.

*Oversight.* Anthropic's position is that a security team gains central visibility and controls over agentic work, because all of it runs in one environment that Anthropic manages. The full architecture is covered in the security best practices guide on the Anthropic Trust Center.

*Special configurations.* Anthropic said in an update dated December 15, 2026 that the unified experience had become available to Claude Enterprise organizations using customer-managed encryption keys (CMEK) or a HIPAA-ready configuration. The two paths differ. An organization with CMEK needs only an Owner to turn it on. An organization with a HIPAA-ready configuration has a prior step: the Primary Owner applies the unified HIPAA configuration first, and an Owner can turn the experience on after that.